One morning a deputy general counsel receives a contract flagged as departing from the team's standard terms. A second contract that worries him was not flagged at all. Should he read the flag as a verdict, and the silence as approval?

Neither reading holds for Renewal Watcher, the managed-agent template in anthropics/claude-for-legal. Its README says escalation routing follows the configured escalation matrix, the playbook's record of who handles which approvals, and does not make the escalation judgment. In its words, the matrix is "a router, not a reviewer." A flagged playbook deviation may still be acceptable in context, and an unflagged term may still need attention. So he reviews both contracts himself. The same limit applies to outcomes: the agent recommends an action, and a lawyer decides whether to cancel, renegotiate or let a renewal run.